**What a continue request cannot carry, and what follows for async tools**

A message thread (Messages API beta, header `message-threads-2026-08-12` on every request) begins with a create request, `"thread": {"type": "create"}`, which holds the full `messages`, `system` and `tools`. Later turns are continue requests that name the previous response in `previous_message_id` and send only new messages. The thread is append-only. These properties shape how async tools, whose calls keep running while the conversation moves on, work on a thread.

Tool definitions are fixed at creation. Sending `tools` on a continue request is a 400, even when the value is `null`. The wait tool, which belongs to the async tools feature, therefore has to be in the create request's `tools` list.

Position matters for a late result, meaning the result of an async call that is delivered on a later request. It belongs in the first message of the continue request, and any text in that message comes after it. Correct placement does not guarantee acceptance: any continue request that delivers a late result may come back as a 404 with code `thread_not_found`, including on a thread that answered moments ago.

Messages already sent are out of reach. The async tools procedure for a response that you leave out has you change the `user` message you sent last, and no later request on a thread can do that.

Both the 404 and the edit have the same remedy, a replay: the whole conversation, taken from the copy your code keeps, goes out in a new create request. After a 404, include the result in it. A create request accepts every result that a request without `thread` accepts. For the edit, change your copy first and then replay. The replacement thread is short-lived like the first and can expire too.